Each Monday a paid-search specialist at an online retailer exports a file of several hundred ads. She hunts for the weak ones, writes replacements, and counts characters so each one fits. The job eats hours.

Anthropic's Growth Marketing team automated this kind of work, as described in "How Anthropic teams use Claude Code", published July 24, 2025. The team built an agentic workflow that took CSV files containing hundreds of ads and processed them. It identified the underperformers and generated new variations within strict character limits.

The system used two specialized sub-agents, helper agents within the larger workflow. Anthropic reported that it generated hundreds of new ads in minutes instead of hours. The article presents this as an example of custom automation that would traditionally require dedicated developer resources or expensive software.